A department head wants to know what a history teacher ends up with after asking Claude to split one lesson into three levels as Word files, and what those files are called.

The `k12-lesson-differentiation` skill, in Anthropic's `anthropics/k12-teacher-skills` repository, renders them on its Word path with this command, where `$OUTPUT_DIR` is the output folder:

```bash
bash scripts/render_all.sh differentiation.json "$OUTPUT_DIR"
```

A single invocation of `render_all.sh` writes four Word documents:

- `$OUTPUT_DIR/teacher_plan.docx`
- `$OUTPUT_DIR/worksheet_group_a.docx`
- `$OUTPUT_DIR/worksheet_group_b.docx`
- `$OUTPUT_DIR/worksheet_group_c.docx`

The script also writes `.html` files and `differentiation.json` as working files. The teacher sees only the four Word documents. The working files remain in the folder, since later revision turns re-render from them.